Choosing a Model Context Protocol (MCP) server feature depends on what is offered and who uses it. A function that the AI model executes is exposed through Tools. A templated message or workflow intended for users belongs to Prompts. Context and data that either the user or the AI model can draw on is offered through Resources. MCP servers, the services providing context and capabilities, can offer clients any of these features.